**Q: Most of my system prompt never changes, but a small piece differs per request. How do I make that cache-friendly in the TypeScript Agent SDK?**

For a custom prompt, pass `systemPrompt` as an array of strings and put the exported `SYSTEM_PROMPT_DYNAMIC_BOUNDARY` constant between the static part and the per-request part. The static part can then be cached.

```typescript
import { query, SYSTEM_PROMPT_DYNAMIC_BOUNDARY } from "@anthropic-ai/claude-agent-sdk";

const result = query({
  prompt: "Analyze this code",
  options: {
    systemPrompt: [staticPart, SYSTEM_PROMPT_DYNAMIC_BOUNDARY, perRequestPart],
  },
});
```

Claude Code's own prompt has a different switch. With `{ type: 'preset', preset: 'claude_code' }`, add `excludeDynamicSections: true`. That moves per-session context into the first user message, which gives better prompt-cache reuse across machines.